An administrator who inherited a fleet of developer Macs adds an exception so Claude can use simulated devices despite the company's required sandbox. Everyone restarts, and Claude still has no control of the simulator. Older policies from his predecessor are the first thing to inspect.

The exception he added, `allowMobileSimulatorToolsOutsideSandbox` set to `true`, lets Claude's iOS Simulator tools in Claude Code Desktop (public beta, macOS) work alongside a sandbox required in managed settings, with the build scripts and apps they run executing on the Mac outside the sandbox. It doesn't outrank two other settings: `disableMobileSimulatorTools` set to `true`, and Claude Desktop's `allowedWorkspaceFolders` policy set on the Mac, which turns the tools off on Claude Desktop v5.1231.0 or later. The tools remain off while either one is present. He needs to remove whichever is set, or both if he finds both.